**Getting `TodoWrite` rather than the Task tools**

Claude Code supplies one of two styles of task tracking to a session, such as one started from the Python Agent SDK. The standard choice is a set of four tools: `TaskCreate`, `TaskGet`, `TaskUpdate` and `TaskList`. The alternative is the single `TodoWrite` tool. Either style appears only where task tracking is available, which from Claude Code v2.1.268 means Claude Opus 4.7, Claude Sonnet 4.6, Claude Haiku 4.5 and earlier models by default, or any other model after you opt in. To swap the four tools for `TodoWrite`, set this environment variable:

```bash
CLAUDE_CODE_ENABLE_TASKS=0
```